Risk detection in self-hosted Claude Managed Agents, which flags risky agent sessions, has provider-specific setup for two inference providers. With Claude Models on Google Cloud (Google managed), allow this value in the `constraints/vertexai.allowedPartnerModelFeatures` organization policy:

```
publishers/anthropic/models/claude-haiku-5-5:structured_outputs
```

With Microsoft Foundry, compare your deployment's name with the model ID. If the two differ, map the model ID.